A Jira ticket can go directly to an agent that picks up the work and completes it, and some Atlassian customers already work this way, Anthropic's Atlassian case study reports. Many of Atlassian's customers are software and IT teams whose code review and code generation often require reading across large repositories. The model behind both the ticket-taking agent and that coding work is Claude.